**Sign-in flow** is an OAuth field of a managed MCP server in Claude Desktop that appears once **Tenant ID** is entered. To use **Auto-connect** (`oauth.autoConnect`, no-click sign-in on Windows in version 20.10192.0 or later) with Microsoft Entra ID, set it to the OS identity broker, listed as **OS identity broker (WAM / Company Portal)**, and put the tenant's ID in **Tenant ID**. Claude Desktop then signs in with the work account that the user added to Windows.